**Comparison bases in the Claude Code `/diff` pane**

The `/diff` pane compares the working tree against one of three bases. The default is HEAD split at the session's start, using the start the engine gives in `$.session.usage()`, so a resumed session keeps its first start and `/clear` begins anew. The others are plain HEAD and the merge-base with the default branch. The choice is kept per repository in the plugin's store, and the base line under the header names any base other than the session's.